**Reconnected GitHub and changed roles, and Claude still won't link**

Suppose an admin has edited GitHub roles, reviewed the app's permissions, then disconnected and reconnected GitHub, yet the Claude GitHub App still fails to link to the Claude organization. None of those steps can succeed when the organization has zero data retention (ZDR) enabled for Claude Code. ZDR doesn't let Anthropic store the GitHub connection that linking requires, whatever the roles or permissions are.